**My Add custom connector dialog in Claude has a "Sign-in method" menu. Where do I put my key, and how do I say which header carries it?**

In that form of the dialog, open the **Sign-in method** menu and choose **API key**. Enter the key, then under **Send as** choose the header that Claude sends it in when calling your Model Context Protocol (MCP) server. Everyone who uses the connector shares that key.

For any other header, click **Add extra header** under **Other options**. Claude's **Add custom connector** dialog has more than one form, so instructions that mention **Additional headers** or **Request headers** describe the form with Sign-in or Authentication choices.